The `environment_id` parameter, together with `agent`, tells the Python SDK which existing resources a new Claude Managed Agents (beta) session references. Both the agent and the environment are created separately beforehand; `agent` and `environment` below are those objects, and `client` is the SDK client.

```python
session = client.beta.sessions.create(
    agent=agent.id,
    environment_id=environment.id,
)
```

The result is an instance of that agent inside that environment, and it maintains conversation history across multiple interactions. On Amazon Bedrock, most standard session samples need changes.